Helen, an HR generalist, has typed "compare these" above three payroll proposals and suspects that the request is too thin. Claude Academy's example prompt for a vendor comparison shows what to add. It gives the deadline ("need to decide by Friday") and the audience ("I need to present this to our CFO"). It lists the dimensions: "base monthly costs and fees, onboarding timelines, contract lengths and terms, key feature differences, and support options." It asks for a comparison spreadsheet that shows everything side by side and is easy to scan. It also asks Claude to flag problems: "hidden fees, concerning contract terms, major feature gaps." Helen can follow the same pattern in her chat with Claude, substituting her own vendors, date and audience.